One 1920x1080 screenshot is acceptable for some Claude models and too big for others. It passes where the ceiling is 2,576 pixels on the long edge and 4,784 visual tokens (about 3.75 megapixels), and it fails where the ceiling is 1,568 pixels and about 1.15 megapixels. The larger allowance belongs to Claude Opus 4.7 and later, which includes any model supporting the `computer_toolset_20260801` computer use toolset on the Claude API. The smaller one applies to earlier models.